Oluwaseun administers an Anthropic organization that is on zero data retention. One workspace has outside storage attached for safeguards data, and he wants to detach it from Terraform.

For organizations with zero data retention, `inference_data_privacy.safeguards_storage` in the `anthropic_beta_workspace` resource of the Anthropic Terraform provider behaves in a particular way. Setting it to `none` turns retention off and detaches that field's External Storage. Changing it to `external` turns retention on. These organizations must use the Console to change it to `internal`. Oluwaseun therefore writes `none`:

```terraform
betas = ["efs-2026-10-01"]
inference_data_privacy = {
  safeguards_storage = { none = {} }
}
```

Because this change detaches storage, an Admin API key cannot make it; he uses an OAuth token or an API key that belongs to a user or a service account. The detach takes effect some time after the apply.